Two minutes (120000 milliseconds) is the default timeout Claude Code gives a foreground Bash or PowerShell tool command. To change it, set `BASH_DEFAULT_TIMEOUT_MS`, as in this five-minute example:

```json
{
  "env": {
    "BASH_DEFAULT_TIMEOUT_MS": "300000"
  }
}
```

Large values have a side effect in unattended sessions. If the number exceeds the default background-command time limit, a limit that exists from Claude Code v2.1.285 onward, it takes that default's place.